**Q: In an email-agent demo listener (claude-agent-sdk-demos), do I have to parse Claude's free-text reply myself to get fields I can branch on?**

No. Call `context.callAgent` on the handler's `ListenerContext` with a prompt and a JSON Schema, and you get a structured result. The schema has `type: "object"` with `properties` and `required`, and the TypeScript type parameter is an interface that matches it. A trimmed version of the `smart_classifier` example:

```typescript
interface ClassificationResult {
  priority: "high" | "normal" | "low";
}

const classification = await context.callAgent<ClassificationResult>({
  prompt: `Classify this email: ${email.subject}`,
  schema: {
    type: "object",
    properties: {
      priority: { type: "string", enum: ["high", "normal", "low"] }
    },
    required: ["priority"]
  },
  model: "haiku"
});
```

The example picks `"haiku"` for fast classification. The optional `model` field accepts `"opus"`, `"sonnet"` or `"haiku"` and defaults to haiku.